**New to Claude here. Can someone give me the exact clicks to end every session on my account?**

Use a web browser, since the Claude mobile apps for iOS and Android don't currently have this option:

1. Visit claude.ai and sign in to your account.
2. Click your initials in the lower left corner.
3. Select "Settings" from the menu.
4. Go to the "Account" section.
5. Click the "Log Out" button.
6. Confirm your choice when prompted.

Once you confirm, Claude immediately signs you out on all devices where you were logged in. Getting back in on any of them requires Google login or a login link sent to your email address.